A game studio's story engine inserts new instructions mid-conversation as messages with `role: "system"`. Its router sometimes sends a turn to Claude Opus 4.7, and those turns fail with a 400 error. Only select Claude models accept system-role messages, and Opus 4.7 rejects them.

The developer's first idea is to delete those messages from the database. Keep them in the stored history instead, and shape each request in the code that chooses the model, here the router. For a model that doesn't accept these messages, leave them out of that request. Any instructions or tool changes the model still needs go into that request's top-level system prompt and tools.

The stored copy stays intact for the return trip. Back on a model that accepts system messages, the router sends the full stored history again with the original system prompt and tools.